**Linked billing: connections that end without email**

A Linked billing connection (beta, Claude Platform OAuth) lets an app bill Claude API requests to a customer's organization. It ends with no email to the customer in these cases:

- An Admin of the app's organization unlinks the customer in the Console.
- The app's back end reuses a refresh token more than 30 seconds after its first use.
- The test user who approved the connection is removed from the app's **Test users** list.
- The app is deleted, which ends every connection at once.